**To keep things fast, my Claude Code command hook runs its check in a background process and exits right away. The denies get ignored. Why?**

They arrive too late. For a command hook that isn't async, Claude Code finishes reading the hook's output shortly after the hook's own process exits. If the background process prints a deny after Claude Code has stopped reading, that deny doesn't block the tool call.

Reorder the script so the decision comes first. Run the check in the foreground and print the decision before you start any background process. Then redirect that background process's stdout and stderr, for example with `>/dev/null 2>&1 &` in Bash.